While tidying a helper in the Anthropic SDK for Rust, a developer types out the names she needs by hand, although generated code holds the same names, and then explains the private function in a six-line note. Both choices can come back in review under REVIEW.md in Anthropic's anthropic-sdk-rust repository.

The file marks as Important a hand-written list of fields, variants or names that generated code also carries, under two conditions: a missed member would cause a bug, and there is no tripwire test, a test that trips when a member is missed. If her list meets the first condition, she needs that test.

Her note breaks a rule on comments. A comment is reported when it restates the code, or when it runs past three lines on a symbol that is not public. She cuts it to three lines or fewer and removes whatever repeats the code.